A Claude Tag request can be refused with no block rule in sight. In an environment that Anthropic hosts, this happens when nothing matches the request and its host is named in an allow entry restricted to certain methods or paths, whichever Bundle level holds that entry. Entries for `*` and entries restricted by port alone do not trigger the refusal. Unmatched requests to all remaining hosts pass only when the environment's network access setting permits them. This is the no-match step in Agent Proxy's order of precedence for domain entries, which Claude Enterprise organizations set through the beta Claude Tag API.